**Am I right that the live build in the Code w/ Claude 2026 Google Cloud session brings in MCP servers and subagents, and not only Claude on its own?**

Yes. The description of "Building with Claude on Google Cloud," a session at Code w/ Claude 2026, says the build uses Claude and Google Cloud "alongside subagents, MCP servers, and custom skills." That makes three named additions to Claude and Google Cloud: the two you mention, plus custom skills. The presenters say they apply this combination to a feedback app that spans five roles and the full software lifecycle, built live from zero to deployed in thirty minutes.